**Gateway sign-in in Claude Desktop fails at the last step, with the callback rejected over its referrer. How do I find out which host is the problem and allow it?**

Look in the app log. When Claude Desktop on third-party (3P) rejects the sign-in callback because of its referrer, the log names the rejected host. Add that hostname to `additionalRedirectReferrerHosts` in the `inferenceGatewayOidc` object. The attribute is a space-separated list of hostnames that are accepted as the callback's referrer, besides the authorization URL's host:

```json
"additionalRedirectReferrerHosts": "sso.example.com login2.example.com"
```

`inferenceGatewayOidc` is deprecated in favor of `inferenceIdpOidc`, but it keeps working and no end date has been set.